A service that performs one simple task a very large number of times has reason to begin on a fast, cost-effective Claude model. So does an application with strict latency requirements, a build on a tight budget, or a project in early prototyping and development. Beginning on Claude Haiku 5.5 gives them faster iteration and cheaper development, and it often proves enough for common applications. This way of starting is named efficiency-first.